**Q: I added sites to `allowedEgressHosts`, so Claude's sandbox can reach them now, yes?**

Only if your corporate firewall lets them through too. In Claude Desktop on third-party (3P), `allowedEgressHosts` is the agent egress allowlist, which controls what the agent's web-fetch and shell tools can reach. It is independent of the perimeter firewall, and a host it allows stays unreachable when the perimeter blocks it.

So when sandbox web access is configured, allow the hosts in `allowedEgressHosts` on the perimeter firewall as well. If you use `$packageManagers`, the in-app **Egress** section lists each host behind it. If public web pages are open to Web Fetch, also allow the websites that Claude should open.